**If I ask for March and someone was last active on April 1, or back in February, what last-activity value do I get?**

Neither date can appear. For the Claude API's List User Activity endpoint (`GET /v1/organizations/analytics/users`, Claude Enterprise, `read:analytics` scope), `last_activity_date` depends on how you specify time.

In single-day mode, where you pass `date`, it equals that requested day. In date-range rollup mode, it is the latest active day from `starting_date`, which is included, up to `ending_date`, which is excluded. With `starting_date=2026-03-01` and `ending_date=2026-04-01`, April 1 falls outside the window, and February is ruled out because the value is never earlier than the window start. All of these are UTC days. The field is omitted while last-activity reporting is not enabled for the organization.